**Q: Chatty question, sorry: I ran `/ip-legal:takedown --send` and got a big box saying "BEFORE THIS TAKEDOWN GOES ANYWHERE". What is that, and can I just skip past it?**

That box is Step 7 of send mode in the ip-legal plugin's takedown skill (anthropics/claude-for-legal), which the skill calls the "loud gate" before delivery. It warns that a DMCA takedown is a statement under penalty of perjury, and that signing and sending one is a sworn declaration with specific legal consequences, not a routine administrative step. Skipping it is not an option the skill allows: it tells Claude not to write the final output unless you have explicitly engaged with the gate.